**When an owner has to step in for a listed tag value**

Two problems with list-only tag keys in Claude's project tags beta can need an owner. If the value you want was archived, an owner restores it; a value that simply isn't on the list can be added. If the list has reached its limit on active values, an owner can archive some in claude.ai. The Admin API signals the first problem with `tag_value_not_on_list` and the second with `too_many_listed_tag_values`, each with status `400`.